A `CitationsSearchResultLocation` represents a citation of a `search_result` block in the Claude API C# SDK. It exposes `CitedText`, the cited passage, along with `Source`. Its name begins with the plural `Citations`, unlike `CitationCharLocation` or `CitationPageLocation`. Match it on the `.Value` of an entry from `TextBlock.Citations`.

```csharp
switch (citation.Value)
{
    case CitationsSearchResultLocation s:   // search_result blocks
        Console.WriteLine($"{s.CitedText} ({s.Source})");
        break;
}
```